Three kinds of credential can authenticate a structured outputs call to the Claude API made with cURL. A CI job or similar workload gets its token from Workload Identity Federation. A developer holding a Developer API key can send that key rather than a token. Someone signed in through the CLI sends the access token printed by `ant auth print-credentials --access-token`. In that last case, the POST to `https://api.anthropic.com/v1/messages` carries these headers:

```bash
-H "content-type: application/json" \
-H "Authorization: Bearer $(ant auth print-credentials --access-token)" \
-H "anthropic-version: 2026-10-21"
```